**Letting a reviewer restore a dropped grading criterion**

Someone reviewing how a Claude-powered app will be graded cannot tell from a bare list whether a missing criterion was rejected or simply overlooked. If response length is absent, for example, they have to guess. The remedy is for whoever proposes the grading criteria to show the work behind them, naming the candidates that were set aside and giving a one-line reason. A rubric proposal written this way covers both included and excluded criteria, so the reviewer can restore any that matter.